**`claude_code.managed_settings_resolved`** is an OpenTelemetry (OTel) event introduced in Claude Code 2.1.274. It reports the managed-settings sources and the state of the policy helper. Redacted settings and digests are included when this variable is set:

```bash
export OTEL_LOG_MANAGED_SETTINGS=1
```

The same version added an `effort` attribute to the `claude_code.llm_request` trace span, matching the `api_request` event.